# Questions about a `/ship` or `/steward` watch that ended

In Claude Code, a watch is the work that Claude keeps doing on your pull request after `/ship`'s review or after you type `/steward`. Claude's messages call that work a check-in, and a `Stopped watching` line explains each ending.

**I left a pull request open for a week. Why did Claude stop?**
Watches last about seven days. At that point the line reads `the watch reached its time limit`.

**Can declining a permission prompt end the watch?**
It can. If Claude doesn't set a next check-in during its last turn, the watch ends, and a declined prompt or an error is an example of how that happens. The reason contains `Claude's last turn` or `the watch had no next check-in set`. Claude Code before v2.1.339 prints `the watch stalled`, and before v2.1.331 it prints `no next check-in was set`. When the line includes `Fix that first`, deal with the error above it. Then type the command that the line gives.

**What do I do about plan mode?**
For `this session is in plan mode`, leave that mode and enter the command from the line.

**How do I restart a watch from a background session?**
For `this session runs in the background`, use a new terminal: open it in the checkout that holds the branch, run `claude`, and enter the line's command in that session.

**What does `you asked` mean?**
You typed `/ship stop` or `/steward stop`.

**Why did my stop command find nothing?**
No watch was running when you typed it. Claude Code says so with `Nothing to stop. This session isn't watching a pull request` or `No pull request is being watched in this session`. Scroll up and look for a `Stopped watching` line.